A freelance developer is midway through work in a client's repository. He wants real fixes for code that is exposed by default, not a list of recommendations, but he does not want his working files altered.

The Claude Security plugin for Claude Code addresses both wishes in Stage 1 (Default Attack Surface Reduction) of its attack-surface-analysis skill. The stage tells Claude to "give a concrete patch, not only advice." Each gate, meaning a change that puts default-reachable but unused code out of an attacker's reach, is delivered as a patch file under the stage's `gates/` directory. The user's checkout is never edited. The developer's files therefore stay as he left them, and the proposed changes wait in `gates/` as separate patch files for him to read.